An auction-house cataloging tool calls Claude through Amazon Bedrock and plans to offer its business clients an arrangement in which requests aren't retained. A developer searches the AWS console for an Anthropic setting and finds nothing under that name.

The offering is zero data retention (ZDR) for end customers, meaning the company's own customers, and on Bedrock it runs through an AWS trusted access program. In the Amazon Bedrock console, open **Trusted access programs** and look for the **Zero Data Retention for Platforms** card. The AWS CLI refers to the same program as `anthropic-zdr-platform`, and its commands run with `--region us-east-1`. This one shows the account's status:

```bash
aws bedrock get-trusted-access-program \
  --program-identifier anthropic-zdr-platform \
  --region us-east-1
```

Before requesting access, ask the Anthropic account team whether the company can offer ZDR. Only eligible business customers can get it.